`budget_tokens` controls the depth of thinking when a Claude API request uses extended thinking, the deprecated fixed-budget setting. If adjusting effort leaves the thinking unchanged, `budget_tokens` is the value to change. Claude Opus 4.5 (`claude-opus-4-5-20251101`) has a specific relationship between the two controls: effort shapes the whole response on that model and works together with the budget.